**Worked Example: Booking a Meeting Room with a Claude API Tool (Python)**

An office assistant uses the Claude API to reserve rooms. Claude requests a tool call and supplies the inputs, and the application's own Python code carries out the booking.

The team first called the tool `room`. They renamed it `book_meeting_room`, because tool names should be specific: `get_current_weather` is a better name than `weather`, and the same reasoning applies here. The function below receives the input that Claude produced. The `reserve` argument is the application's own booking function.

```python
ROOMS = {"Atlas": 4, "Borealis": 12}

def book_meeting_room(tool_input, reserve):
    room = tool_input.get("room")
    people = tool_input.get("people")
    if room not in ROOMS:
        return f"Unknown room {room!r}. Choose one of: {', '.join(ROOMS)}."
    if not isinstance(people, int) or people < 1:
        return "'people' must be a whole number of at least 1."
    if people > ROOMS[room]:
        return f"{room} seats {ROOMS[room]}, which is too few for {people}."
    try:
        return reserve(room, people)
    except TimeoutError:
        return "The calendar service timed out. No booking was made."
```

Follow one request through it. A user asks for Atlas for a team of nine, and the input arrives as `{"room": "Atlas", "people": 9}`. The three checks run ahead of `reserve`, since an application should always validate tool inputs before execution. The capacity check fails, so nothing is written to the calendar.

What goes back to Claude is "Atlas seats 4, which is too few for 9." Errors should be handled gracefully and described informatively so that Claude can adapt, and this message gives it grounds to suggest a larger room. The timeout branch follows the same rule by catching the exception and stating that no booking exists.